**Q: We start Claude Code self-hosted runners on demand. How do I measure how long a new one takes to become useful?**

On-demand runners expose two Prometheus metrics for this on Claude Code v2.1.330 or later. Both start the clock when Anthropic issues the runner's work order.

`claude_code_self_hosted_runner_order_to_registered_seconds` stops when Anthropic accepts the runner's registration. `claude_code_self_hosted_runner_order_to_first_session_seconds` stops when Anthropic assigns the runner its first session.

Expect a gap in the second one: it's absent on a standby runner that `--min-idle` starts. If some runners never report `order_to_first_session_seconds`, check whether they are standby runners before treating it as a fault. Self-hosted environments are in public beta on Team and Enterprise plans.